"Can it open the pages its searches find, without then wandering on to links found in those pages?" Marcus, an editor at a trade magazine, asks this about the fact-gathering agent his newsroom manages with Terraform.

The answer is `server_tool_results` in the Anthropic Terraform provider's `anthropic_beta_agent` resource, found under `tools.agent_toolset_20260401.configs.web_fetch.url_sources`. It sets which of the web_search and web_fetch tools' results contribute URLs that web_fetch may fetch. Its default is "all", and it also accepts "none" or an `only` or `except` list. Each name in such a list must be "web_search" or "web_fetch".

To let search results contribute URLs while leaving out the results of earlier fetches, the newsroom lists only the search tool:

```terraform
url_sources = {
  server_tool_results = {
    only = { tools = [{ name = "web_search" }] }
  }
}
```

Custom tools are handled by a separate attribute, `client_tool_results`.